An analyst on an investor relations team has a company report in one long file, with sections on medical research and software engineering. He wants Claude to receive only the part that bears on a question, but he has no way to pick out a part from a single block of text.

The first two steps of retrieval-augmented generation (RAG), the technique of retrieving relevant text and adding it to Claude's prompt, address this. Step one breaks the document into manageable pieces called chunks. One chunk per report section is a workable split, so Medical Research becomes one chunk and Software Engineering another. Step two converts each chunk into an embedding, a list of numbers produced by an embedding model. Because every chunk has its own embedding, a later search can compare a question with each section separately and return the closest one.